**Why new Python scripts appear during a Claude coding task**

New files that show up while a Claude coding agent works, especially Python scripts, may be there for testing and iteration. Claude's latest models (the current lineup includes Claude 4.6 and later) sometimes write such files ahead of saving the finished output. The habit can lead to better results, most of all in agentic coding. Anthropic describes it as Claude using files as a "temporary scratchpad".